Felix is a sighted freelance developer who starts a task in Claude Code, drifts to his email, and returns ten minutes later to discover that Claude had been waiting on him the whole time. A blind colleague told him that her setup makes a sound at such moments, but Felix wants to keep the usual visual interface.

His colleague uses screen reader mode, where Claude Code replaces the interface with plain text and rings the terminal bell when it needs attention. Felix doesn't need that mode. The `preferredNotifChannel` setting gives a similar bell outside screen reader mode: with the value `"terminal_bell"`, Claude Code rings a terminal bell when Claude is waiting on him.

He adds the setting to his settings file:

```json
{
  "preferredNotifChannel": "terminal_bell"
}
```